The OAuth `state` parameter protects a Zoom App against CSRF (cross-site request forgery), and the Zoom plugin's security guide (anthropics/knowledge-work-plugins) says always to validate it. The app generates it before the OAuth redirect and stores it in the session. On the callback, a mismatch returns HTTP 403 before any token exchange.

```javascript
const state = crypto.randomBytes(16).toString('hex');
req.session.oauthState = state;

app.get('/auth', (req, res) => {
  if (req.query.state !== req.session.oauthState) {
    return res.status(403).send('Invalid state - possible CSRF attack');
  }
  // Proceed with token exchange
});
```